**Which mode a session starts in when none is passed**

On a third-party provider, with telemetry off, or on a fresh install, a Claude Agent SDK for TypeScript session that names no mode has started in `default` mode since release 0.3.302. Release 0.3.286 had behaved differently: it deferred to Claude Code, honored a settings `defaultMode`, and began in auto mode (as `claude -p` does) on third-party providers or without telemetry. The option that settles the question explicitly is `permissionMode`.

```ts
permissionMode: 'default' // manual approvals
permissionMode: 'auto'    // auto mode
```